Task completion rates alone are not enough to measure an AI agent deployment, in one report's view; organizations should also track whether people are taking on progressively higher-leverage problems. Behind that recommendation is an interpretation of survey data: agents appear to elevate work rather than primarily displace it, taking over execution as humans concentrate on judgment, relationships and learning. The interpretation and the recommendation come from the 2026 State of AI Agents Report on claude.com.